Calling `/v1/organizations/me`, an endpoint of the Claude Admin API, tells you which organization owns the credential you authenticated with. The Python SDK exposes it as `organization.retrieve()` on the client:

```python
import anthropic

client = anthropic.Anthropic()

organization = client.organization.retrieve()

print(f"id: {organization.id}")
print(f"name: {organization.name}")
```

The sample response has three fields, `id`, `type` and `name`:

```json
{
  "id": "12345678-1234-5678-1234-567812345678",
  "type": "organization",
  "name": "Organization Name"
}
```